"The human in the loop," as Claude Academy's AI Fluency for Students course uses the term, is the decision-maker in an interaction with AI. This person steers the interaction with judgment, creativity and ethics. The role also means maintaining decision-making control, and the course applies that to all AI interactions. The term gives Lesson 5 of the course its title.